A developer who needs to know which OAuth scope goes with a given Zoom API endpoint can look it up in an endpoint-to-scope mapping drawn from developers.zoom.us/docs/integrations/oauth-scopes-granular. For Zoom Phone, the entries read as `phone:<action>:<resource>`, sometimes followed by `:admin` or `:master`; `phone:delete:audio:admin` is one example. That mapping ships with the Zoom plugin for Claude in the anthropics/knowledge-work-plugins repository, under the plugin's OAuth skill, at this path:

```
partner-built/zoom-plugin/skills/oauth/references/granular-scopes.md
```